# How to Announce a Roadmap Change

This procedure comes from roadmap-update, a skill in Anthropic's product-management plugin (GitHub repository anthropics/knowledge-work-plugins).

**Start by identifying the trigger.** The skill names six common causes of a roadmap change:

- Leadership sets a new strategic priority.
- Customer feedback or research changes priorities.
- A technical discovery changes estimates.
- Another team's dependency slips.
- Resources change, because the team grows or shrinks or a key person leaves.
- A competitor makes a move that requires a response.

**Then communicate in five steps, in this order.**

1. *Acknowledge the change.* Be direct about what is changing and why.
2. *Explain the reason.* Name the new information that drove the decision.
3. *Show the tradeoff.* Say what was deprioritized to make room, or what is slipping.
4. *Show the new plan.* Provide the updated roadmap with the changes reflected.
5. *Acknowledge impact.* State who is affected and how.

The fifth step carries a specific obligation. Stakeholders who were expecting the deprioritized items need to hear about the change directly.

**Format the new plan so that it can be scanned.** For the updated roadmap in step four, the skill's output guidance applies: it tells Claude to use a clear, scannable format and notes that tables work well for roadmap items. Status is written out in text, using five labels: **Done**, **On Track**, **At Risk**, **Blocked** and **Not Started**.